**Cleaning up after a token leak: should I wipe all the older Secrets in the `mcp-tunnel` namespace?**

*Our Helm install of the Claude Enterprise MCP tunnel now runs on a new connect token Secret that I created by hand.*

No. The final step deletes one Secret: the one whose name you recorded from `tunnel.connectTokenSecret` before switching, which holds the leaked connect token. The Secret named `mcp-tunnel` must stay.

Delete the recorded Secret only after confirming that the gateway pods read the new Secret and no other. This deletion applies when you store the token yourself. When a secrets tool writes the token, the existing Secret is kept and updated instead.